**I assumed the diligence-grid agent would hand me a finished Excel workbook. Doesn't it?**

It ships CSVs only. The `diligence-grid` cookbook in anthropics/claude-for-legal leaves xlsx to the deploying team, because producing it from the headless agent requires a trusted runtime and a macro surface that the cookbook deliberately does not assume. You convert the CSVs on your own Excel surface: Claude in Excel, openpyxl, or Google Sheets via the Sheets API. The workbook structure is in `corporate-legal/skills/tabular-review/references/excel-output.md`. It calls for hidden `_source` columns, cell comments that show the quote on hover, state-based fills, a `Verified` dropdown per column, and `_schema` and `_summary` sheets.